An IT program manager must estimate how large a project it would be to wrap Zoom's whole room-management interface in an internal library. He wants counts before he commits engineers.

The Zoom Rooms API inventory in the partner-built Zoom plugin (`rooms.md` in anthropics/knowledge-work-plugins) supplies them. It covers 121 endpoint operations across 70 path templates, grouped under 10 tags. An operation is one method on one path, so a single path template can carry several operations.

| Tag | Operations |
|---|---|
| Workspaces | 33 |
| Zoom Rooms Content | 31 |
| Zoom Rooms | 20 |
| Zoom Rooms Location | 10 |
| Zoom Rooms Calendar | 7 |
| Zoom Rooms Tags | 7 |
| Visitor Management | 6 |
| Zoom Rooms Account | 4 |
| Zoom Rooms Devices | 2 |
| Room Apps | 1 |

Workspaces and Zoom Rooms Content together hold 64 of the 121 operations, a little over half of the work he is sizing.